An infrastructure engineer at a furniture manufacturer wants to sign tunnel certificates with the company's in-house authority. The file he has at hand is a bundle of several certificates joined together, and he is unsure whether it can be registered.

For MCP tunnels on Claude Platform (research preview), the upload must be a single certificate, so the bundle does not qualify. A CA certificate issued through one's own PKI has to meet these format and extension rules:

- PEM-encoded, one certificate, up to 8 kB.
- `BasicConstraints` present with `CA:TRUE` and marked critical.
- `SubjectKeyIdentifier` present.
- `KeyUsage` including `keyCertSign`.

It must also be within its validity period and use RSA 2048-bit or larger, or ECDSA P-256 or larger, with a SHA-256 or stronger signature. He extracts the one CA that will directly sign the server certificate and uploads it with `POST /v1/tunnels/{tunnel_id}/certificates`.